Monday's planning meeting at a residential solar installer has one agenda item: a tool that condenses roof lease and financing contracts for the legal desk. The developer's ticket reads only "hook up the AI," and nobody knows what has to be agreed first.

A legal summarization project on Claude has three planning steps that come ahead of any code. First, decide whether Claude suits the job; signs include a high document volume, a need for metadata extraction, standardized summaries, precise citations or faster research. Second, determine which details each summary should extract, since Claude can find it difficult to choose them without direction. Third, establish success criteria, such as factual correctness and conciseness, because summary quality often has no clear objective metric.

The developer splits the ticket into those three decisions and schedules the build after them.